# Troubleshooting: outbound connections from a Claude apps gateway

The Claude apps gateway, the service that Claude Code CLI users sign in to, sends requests to your identity provider (IdP), your OpenTelemetry Protocol (OTLP) collectors, and `provider: anthropic` upstreams through a server-side request forgery (SSRF) guard. The guard resolves each hostname, blocks link-local and cloud-metadata addresses, blocks loopback and `0.0.0.0` by default, and pins the connection to the resolved IP.

**A sidecar collector or development IdP on `localhost` is unreachable.** Loopback is blocked by default. For a collector, the preferred fix is its own internal address. When the gateway truly must reach loopback, set this in its environment:

```
CLAUDE_GATEWAY_ALLOW_LOOPBACK=1
```

The variable relaxes the loopback block for every operator-configured URL. It also skips the boot-time warning that checks whether the pod can reach the cloud metadata endpoint.

**You suspect the guard rejects a private IP.** RFC 1918 ranges are allowed, because IdPs and collectors commonly live there.

**Blocked destinations are reachable through your forward proxy.** With proxy-only egress, the gateway hands the proxy hostnames and the address check moves there, so the proxy's allowlist must refuse those destinations. The check also moves to the proxy for the IdP requests it carries when the gateway connects to the IdP by hostname.

**Workload identity stops working after you add egress rules.** A gateway that uses instance-metadata credentials needs the metadata server. Your own egress controls must let that traffic through.